Sixty seconds with no new words, or 10 minutes in total, is how long the microphone can stay on before it turns off, compared with 15 seconds and 2 minutes previously. What was dictated is held without being sent, and tapping again extends that text. Claude Code 2.1.332 set these figures for tap-mode voice dictation.